**Is a bare token string in a text file okay for my sandboxed agent?**

*I was going to echo the customer's access token into a file and call it done.*

The file needs a specific path and a JSON body. For a Linked billing customer's OAuth access token (Claude Platform OAuth, beta), the sandbox credentials file lives at `<config_dir>/credentials/<profile>.json` and has three fields. In Python:

```python
body = {"type": "oauth_token", "access_token": token, "expires_at": expires_at}
```

`type` is the literal string `oauth_token`, and `expires_at` is the token's expiry time in Unix seconds. Check the remaining lifetime before writing, too: the token you put in the file must have more than 30 seconds left before its `expires_at`.